**Why am I told to write down the current `tunnel.connectTokenSecret` value before changing it? Seems pointless once the new Secret works. (Helm, Claude Enterprise MCP tunnel.)**

You'll need that name for cleanup. `tunnel.connectTokenSecret` in `values.yaml` names the Secret holding the tunnel's connect token. When you create a new Secret and point that value at it, the old Secret stays in the cluster. After no install uses the old token and an Owner has revoked it in claude.ai, go through each cluster that has a new Secret and delete the one whose name you recorded.

The name also serves as your fallback during the switch: if new pods don't become Ready, you keep the old token and set the old name again. After revocation, avoid rolling back to any revision that names an old Secret.